**Sending Claude a retrieved article with its title and web address**

When an app has found an article that matches a question, it passes Claude the article's text together with its title and source, so that both can come back in citations. The Claude API format for this is a block whose `type` is `"search_result"`. For an article about refunds, the Python version is:

```python
{
    "type": "search_result",
    "source": "help.example.com/refunds",
    "title": "When you get your refund",
    "content": [
        {"type": "text", "text": "Refunds arrive within 5 business days."}
    ],
    "citations": {"enabled": True},
}
```

The web address goes in `source`, the headline in `title`, and the article's text in the `content` list of text blocks.